The lead-finder skill in Anthropic's Small Business plugin has Claude build a prospect list from public sources when the data provider Apollo is not connected. Its model response reads:

```
"Apollo isn't connected, so I'll build this from public sources — permit
filings, the property association roster, and review sites. Expect a shorter
list than a data provider would give, but every row will be one I actually
checked."
```

The skill holds that web-sourced lists are often better per row, and it tells Claude to say that plainly rather than apologize for the path.